**I'm choosing between the two Bedrock offerings, Claude Platform on AWS, and Azure-hosted Foundry. Where do the 5.6 models work with resumption tokens?**

Claude Platform on AWS is the only one of those four that lists both. A resumption token belongs to Resumable Messages, the beta Messages API feature that spreads one assistant turn over several requests.

For Claude Opus 5.6, Resumable Messages are listed on Claude Platform on AWS and on none of the other three. For Claude Sonnet 5.6, you have two choices: Claude Platform on AWS or Microsoft Foundry (hosted on Azure). Amazon Bedrock and Amazon Bedrock (bedrock-runtime) list neither 5.6 model for this feature. The Claude API itself supports Resumable Messages on both Claude Opus 5.6 and Claude Sonnet 5.6.